You saved your bucket on a new workspace and now want the Claude Console to show it back to you. For Enterprise Frontier Safeguards (EFS, in beta) on Claude Models on Google Cloud (Anthropic managed), go to the Workspaces page and pick that workspace. Your bucket should be the value displayed. A different value, or no such setting at all, means that real requests stay on hold while you get in touch with your Anthropic account team. The setting to read sits under **Data retention** and is called **Cases, transcripts**.